Some of the MCP servers that belong to Claude Desktop itself can run commands or control the computer. A Claude Code hook can recognize Claude Desktop's own servers from the server details it receives, because Claude Desktop marks them there. The marker is named `built_in`, and Anthropic added it to the details given to hooks in version 2.1.337 of Claude Code.